Two sister companies, a kayak outfitter and a campground operator, each run their own booking agent on the same server software and version. Comparing requests side by side, their developers see matching software names and matching labels, and they ask how the calls are told apart.

Both use self-hosted Claude Managed Agents with the Claude API as the inference provider, meaning the service that answers the server's model calls. On those calls, the server's credential is what identifies your organization.

The matching values do a different job. The `User-Agent` header names the server software and its version, and doesn't identify a deployment by itself. The default `metadata.user_id` label, `cma-server`, is the same on every server, so it doesn't identify a deployment, its users, or its sessions either. To learn which organization a server's Claude API calls belong to, check the credential that it is configured with.